**Does the Wealthbox plugin's change-impact skill only look at existing clients? I assumed prospects were left out.**

Prospects are covered too. In the Wealthbox plugin for Claude, the `identify-clients-affected-by-change` skill reads an external change and determines which Wealthbox clients or prospects are likely to be affected. It also determines what follow-up should occur, so the result goes beyond a list of names. The wording on the plugin's Claude marketplace listing is "likely to be affected", which makes the output an assessment of probable impact. This skill is one of five in the plugin, which provides advisor workflows for Wealthbox CRM.